The IT lead of a housing cooperative wants staff to reach a few Model Context Protocol (MCP) servers with one organizational login. She prefers open-source software and would like written guidance that covers both ends of the token exchange.

ThunderID matches both wishes. It is an open-source IAM (identity and access management) project of LF Decentralized Trust, and it supports the MCP Enterprise-Managed Authorization extension in version 1.0 and later. The extension has two roles besides the MCP client: the identity provider issues an ID-JAG (Identity Assertion JWT Authorization Grant), and the MCP server's authorization server accepts it and returns an access token. ThunderID is rated Available for both, which means a production release with no pre-release label.

ThunderID ships a dedicated Enterprise-Managed Authorization guide covering both roles, so she installs 1.0 or later and follows that guide.